**Q: My app still uses Claude Sonnet 4.6. Is it too old for the advisor feature, or are my choices really limited?**

It's supported, and the choice is wide. The advisor tool (beta) lets your main model, called the executor, consult a second model, the advisor, for a plan or course correction. With Claude Sonnet 4.6 as executor, 17 advisor models are valid: Mythos 5.2, 5.1 and 5; Fable 5.2, 5.1 and 5; Opus 5.6, 5.5, 5, 4.8, 4.7 and 4.6; Sonnet 5.6, 5.5, 5 and 4.6 (`claude-sonnet-4-6`); and Haiku 5.5. For example, in Python:

```python
tools = [
    {
        "type": "advisor_20260301",
        "name": "advisor",
        "model": "claude-opus-4-8",
    }
]
```

Claude Haiku 4.5 isn't among the 17. Invalid pairs return a `400 invalid_request_error`.